**Can the Anthropic Terraform provider read an existing RBAC role? If so, what do I pass it?**

Yes. The Anthropic Terraform provider, which is in public beta and installs from the source address `anthropics/anthropic`, includes a data source named `anthropic_rbac_role`. It looks up one RBAC (role-based access control) Role. Its only required argument is `rbac_role_id`, a String holding the ID of the RBAC Role:

```hcl
data "anthropic_rbac_role" "example" {
  rbac_role_id = "<RBAC Role ID>"
}
```

Everything else in the schema is read-only, so the role's ID is the only input you supply. Because the provider is beta pre-release software, Anthropic notes that breaking changes may require updates to your configuration.